**Can I put my MCP server under load without writing my own script?**

I want to see how my MCP server copes with lots of simultaneous calls, but I dread re-implementing the auth and headers in a benchmark script. Is there a shortcut?

Yes, the MCP Inspector has load testing built in. It takes one of its own connections to your server and calls a tool over and over, concurrently. It can also call a weighted mix of tools, resources and prompts. Because the run uses the Inspector's connection, the transport, headers and OAuth are already in place, and you don't rebuild them elsewhere. This shows you how the server behaves under concurrent or sustained traffic. At the end of the run you get a single summary of latency and error rate.